A nightly cleanup job for a library's book-recommendation agent is supposed to remove outdated notes about reading-club picks. Since its author added a second beta value to the requests, every call comes back with status 400.

The notes sit in a memory store, the beta feature of Claude Managed Agents that keeps information across sessions. The failing call is:

```
DELETE /v1/memory_stores/{memory_store_id}/memories/{memory_id}
```

The job sends both `managed-agents-2026-04-01` and `agent-memory-2026-07-22`. On the Claude API, Claude Platform on AWS, and Claude Models on Google Cloud (Anthropic managed), a memory store call with both beta headers fails with a 400 error. The fix is to replace `managed-agents-2026-04-01` with `agent-memory-2026-07-22` on memory store calls instead of adding a second beta.

Session endpoints, including attaching a store to a session, keep `managed-agents-2026-04-01`. Amazon Bedrock differs: its memory store requests use `managed-agents-2026-04-01`, and `agent-memory-2026-07-22` shouldn't be sent there.